Halfway through an endowment's due-diligence questionnaire, a compliance officer at a hedge fund finds a group of questions about how the fund oversees its own use of artificial intelligence. He wonders whether an AI drafting the questionnaire should treat those questions differently.

Anthropic's guide "The AI investment firm" says it does not. In the guide's words, "Claude handles questions about the firm's own AI governance the same way." That same way is the process used for every other due-diligence question: Claude drafts the answer into the allocator's template from approved language and prior responses, cites a source for the answer, and routes any question lacking an approved answer to subject-matter experts. For the compliance officer, an AI governance question with approved wording gets a cited draft, and one without approved wording goes to a subject-matter expert.